While reviewing a colleague's cleanup script, Priya notices that the request withdrawing a pending organization invitation carries a header with a date in it. She asks whether the line is required or can be dropped.

That line is the `anthropic-version` header. On the Claude API's Delete Invite endpoint (`DELETE /v1/organizations/invites/{invite_id}`), it is an optional header whose value is a string. Anthropic's example request for the endpoint does include it, with the value `2026-10-21`:

```bash
curl https://api.anthropic.com/v1/organizations/invites/$INVITE_ID \
    -X DELETE \
    -H 'anthropic-version: 2026-10-21' \
    -H "Authorization: Bearer $ANTHROPIC_API_KEY"
```

Priya's answer is that this endpoint accepts `anthropic-version` without requiring it. She approves the script with the header left in, since that matches the example request.